**Grouping the turns of one Claude conversation in traces**

Each request of a multi-turn Claude conversation produces its own OpenTelemetry span in the Anthropic Python SDK (tracing is beta). A backend can group those spans when they share one value of `gen_ai.conversation.id`. Pick an identifier free of user data, because it leaves your process even when prompts and responses are withheld under `metadata_only`. Then send all turns through a client that carries it as `conversation_id`:

```python
chat = client.with_options(
    open_telemetry={**client.open_telemetry, "conversation_id": "conv_sky_0001"}
)
chat.messages.create(
    model="claude-sonnet-5-5",
    max_tokens=200,
    messages=[{"role": "user", "content": "Why is the sky blue?"}],
)
```